**Q: I'm tidying up old environments and agents in Claude Managed Agents. If one turns out to still be in use, how bad is archiving it?**

A: Bad enough to check first. Archiving an agent or an environment is permanent, and new sessions can't reference an archived one. Any job or service that still creates sessions against that agent or environment will no longer be able to use it, and you can't reverse the archive to get it back.

Before archiving, confirm that nothing still starts sessions with that resource. Archiving a session is one-way too: the session becomes read-only and has no unarchive.